**Q: I figured I'd need my own cron server to run a Claude Managed Agents deployment every morning. True?**

You don't need one. The beta `POST /v1/deployments` endpoint has an optional `schedule` parameter with `type: "cron"`, and a deployment that has it fires automatically on that recurring schedule. Once you set `schedule`, both `expression` and `timezone` are required, so you can't omit the timezone even for UTC. The `timezone` is validated against the IANA timezone database and takes identifiers such as `"America/Los_Angeles"` or `"UTC"`.

```json
"schedule": {
  "type": "cron",
  "expression": "0 9 * * *",
  "timezone": "America/Los_Angeles"
}
```

This example fires at 9am Los Angeles time every day. The `expression` is a five-field POSIX cron string.